A single MCP server in Claude Desktop on 3P can have its own per-call time limit in place of the MCP tool call timeout, `mcpToolTimeoutSec`. The clock keeps running while the user completes a sign-in or consent step mid-call, and the server's progress messages add no time, so be generous with servers that prompt for sign-in. The limit is `toolTimeoutSec` in the server's `managedMcpServers` entry. Only whole numbers between 5 and 3600 seconds take effect; others are ignored, and an empty value leaves the MCP tool call timeout in charge.

```json
"toolTimeoutSec": 900
```